**Q: I heard Claude Desktop has shell commands reviewed in Manual mode. What gets sent for that, and who receives it if we pay through Google Cloud?**

In Claude Desktop 19.39161.1 or later, a Claude tab session in **Manual** mode asks the inference provider to review Claude's shell commands and sub-agents. Each request of such a session describes the session, with details such as folder paths and a user name.

The recipient is your inference provider. With Claude Models on Google Cloud (Anthropic managed), that's the Claude API, operated by Anthropic and billed through Google Cloud. Google Cloud handles the bill, but Anthropic runs the service, and your users' conversations are sent to Anthropic.